**`usage` versus `modelUsage`**

The `usage` field on a Claude Agent SDK result covers the main agent loop only. It is not a whole-tree total. For token and cost accounting across the whole tree, read `modelUsage`, which the Python SDK names `model_usage`. In Python both `usage` and `model_usage` are typed as optional, so confirm they are not `None` before reading them.

```python
from claude_agent_sdk import ResultMessage

def whole_tree_usage(message: ResultMessage):
    if message.model_usage is not None:
        print(message.model_usage)
```